**The `cma-sandboxes` Helm chart**

`cma-sandboxes` is the Helm chart that deploys the dispatcher and the sandbox image of self-hosted Claude Managed Agents sandboxes on a Kubernetes cluster. It supports GKE, EKS and other clusters that have gVisor, with some known gaps that its install guide lists. Every `sandboxes-vX.Y.Z` release publishes the chart, under the same version as the release, at this address:

```
oci://us-docker.pkg.dev/anthropic-public-registry/sandboxes/charts/cma-sandboxes
```